Two requests landed on a developer at a parcel-locker operator on Claude Enterprise. The security team wants to know when someone accepts a risk on a Claude setting; management wants a screen showing where things stand today.

With Security posture available to the organization and the Compliance API enabled on its parent organization, each request has its own view. Security posture is the claude.ai page comparing settings with Anthropic's recommended controls.

Recorded changes arrive through the Activity Feed (scope `read:compliance_activities` or `read:org_audit`). They suit SIEM ingestion, alerts on risky changes, and finding who accepted which risk, when, and until when.

Current results come from an endpoint (scope `read:compliance_org_data` or `read:org_audit`) that returns no history. They suit dashboards, seeing risks in effect, and verifying stored events. Both views need a Compliance Access Key with the matching scope, and they do not always show the same thing.